**Is the Git concurrency cap of self-hosted Claude Managed Agents per session or per server? And how low can I throttle it?**

The cap is per server. `git.max_concurrent_transfers` (`CMA_GIT__MAX_CONCURRENT_TRANSFERS`) is the most Git requests that one server carries at the same time, and its default is `32`. You can lower it as far as `1`, which is the minimum. Don't confuse it with `git.max_session_transfer_bytes`, which does concern a single session but measures bytes of Git traffic instead of simultaneous requests. A new value in the settings file takes effect after you restart your servers.